**Finding the cost and outcome of an agent run (Claude Agent SDK)**

What did the run cost, how many tokens did it use, and did it succeed? The Claude Agent SDK answers these questions in the message that closes the agent loop, which also includes the final text and the session ID. Success, failure or a reached limit can be told apart through its `subtype` and `is_error` fields, and both need checking. That message is `ResultMessage`. It is not guaranteed to be the last item in the stream, because some system events can trail it.